The `refusal` stop reason matters for cost as well as for behavior on the Claude API. A response that ends this way carries `stop_reason: "refusal"`, and some of these refusals are billed. Token counts by themselves do not reveal that spend. When a meaningful share of an application's responses end in refusal, a cost profile sizes them as a separate line item instead of leaving them blended into the totals.